**Which of the financial services plugins for Claude deals with KYC paperwork? I don't see one with KYC in the name.**

Look for the plugin called operations. In Anthropic's open-source financial services set for Claude, operations is the add-on that parses KYC (know your customer) documents and checks them against a rules grid. Those two steps, reading the documents and comparing them with the grid, are the work it is built for.

Operations is one of several add-ons that build on the core financial analysis plugin, which provides the tools and data connectors shared across the set. Add financial analysis from the Financial Services marketplace first, then add operations from the Plugins page. Once added, the plugin activates automatically.